**We ground our gardening assistant in our own plant database and it refuses off-topic requests, but nothing verifies the replies. Is two out of three good enough for non-promptable?**

It isn't. On Claude Platform, where what end customers can do makes an offering promptable or non-promptable, a domain or company-data assistant is non-promptable only when it does all three of these:

1. It answers solely from sources you control.
2. It checks each reply against those sources.
3. It declines everything else.

Your assistant is missing the second condition, the check on each reply against your plant database. The promptable case is one where end customers ask in their own words and get Claude's answers as written, even when the assistant covers only one field.